# Decision guide: which Claude Code control matches the way plugins arrive?

Claude Code plugins are installed from marketplaces, which are the catalogs Claude Code fetches them from, but an administrator has other entry points to consider too. Every control below is enforced through managed settings, the mechanism Claude Code gives administrators for organization-wide plugin rules.

**"People should install only from catalogs we chose."** Allowlist those marketplace sources in managed settings.

**"One catalog should be off limits."** Blocklist that marketplace source. To see where the marketplaces on a machine were added from, run this in a shell:

```bash
claude plugin marketplace list
```

It prints each marketplace's source, such as a GitHub repository or a directory.

**"Nobody should point Claude Code at plugins through a flag or variable."** Managed settings can turn off the `--plugin-dir` flag, the `--plugin-url` flag and the `CLAUDE_CODE_PLUGIN_DIRS` variable. This is listed as its own control, apart from the marketplace lists, so decide on it separately.

**"Plugins from people's claude.ai accounts shouldn't load in the terminal."** Use `syncClaudeAiPlugins`. With that setting an administrator stops plugins from members' claude.ai accounts from loading in terminal sessions.

**"We want to require a plugin, or restrict hooks."** Managed settings handle these as well. An administrator can force-enable plugins, and can limit hooks, the shell commands that run at points in Claude Code's lifecycle, to those from managed settings and force-enabled plugins.

Whichever marketplaces end up permitted, the plugins inside them still run code with the user's privileges. Review each plugin before it is installed, even when its marketplace is on the allowlist.